**Testing a Claude Code channel as a plugin or as a plain server**

How a custom channel is packaged decides how you name it on the Claude Code command line during the channels research preview. A channel is an MCP server that forwards outside events to Claude. If yours exists only as a server defined in `.mcp.json`, not yet wrapped in a plugin, refer to it as `server:<name>`, such as `server:webhook`. If it is a plugin under development, write `plugin:yourplugin@yourmarketplace`. Either form goes after the development flag, `--dangerously-load-development-channels`:

```bash
claude --dangerously-load-development-channels server:webhook
```